Users of a home-renovation estimator stare at a spinner while an agent prices materials. The developer wants the screen to show activity as it happens and needs to know how the app and the agent talk to each other.

Communication in Claude Managed Agents (beta) happens through events, the messages exchanged between your application and the agent. User turns, tool results and status updates are all examples. The app sends the homeowner's request as an event to a session, which is a running agent instance. Claude then runs tools autonomously and streams results back through server-sent events (SSE).

The estimator's backend reads that SSE stream and can pass tool results and status updates on to the screen in place of the spinner. If the backend uses raw HTTP, its requests include the header `anthropic-beta: managed-agents-2026-04-01`.